The `mcp-client-2025-04-04` format of the MCP connector kept tool settings inside the server definition. The connector is the beta Messages API feature that links Claude to remote Model Context Protocol (MCP) servers, and this version of it is deprecated. A server entry looked like this:

```json
{
  "type": "url",
  "url": "https://mcp.example.com/sse",
  "name": "example-mcp",
  "authorization_token": "YOUR_TOKEN",
  "tool_configuration": {
    "enabled": true,
    "allowed_tools": ["tool1", "tool2"]
  }
}
```

Migrate code written this way to `mcp-client-2025-11-20`, which moves tool configuration to the `tools` array.